Three different obstacles force the use of a browser when collecting state Medicaid policy, as recorded in `state-policy/STATES.md`, the checklist of the fraud-detection skill in Anthropic's healthcare plugin. A Radware bot manager stops the curl command-line client from reaching an HTML-only manual of about 55 sections with no PDFs, which is Minnesota's MHCP Provider Manual. Site-wide 403 responses to curl affect about 40 HTML billing-manual pages from Colorado's HCPF. A category select and per-row `__doPostBack` downloads, without static URLs, guard about 70 Part II manuals on Georgia's GAMMIS portal.